While reviewing a pull request, Henrik sees that a tool in his team's Python Model Context Protocol (MCP) server asks the client to write a product description with Claude, then returns whatever comes back without looking at it. He wants a check before the tool hands that result on.

The tool is using MCP sampling, where a server requests text generation from a connected client through `ctx.session.create_message`. A tool can inspect the content type of the result first, return the text when the type is `"text"`, and raise an error otherwise:

```python
result = await ctx.session.create_message(
    messages=[
        SamplingMessage(
            role="user",
            content=TextContent(type="text", text=prompt)
        )
    ],
    max_tokens=4000,
    system_prompt="You are a helpful research assistant",
)

if result.content.type == "text":
    return result.content.text
else:
    raise ValueError("Sampling failed")
```

Here `ctx` is the tool's `Context` parameter, and `prompt` is the string that the tool built.